Someone who wants to look for jobs on Indeed from within Claude can find an integration for that purpose in the Claude marketplace on claude.com. The entry is named simply Indeed. It sums up its purpose in five words, "Search for jobs on Indeed", and offers a link labeled "Add to Claude" for adding it.